**Finding the async toolset classes and their guides**

For an async version of Claude's beta browser or computer toolset in Python, the places to read are the Python SDK's browser toolset guide and its computer toolset guide, which describe the constructor options as well. There is one async class per toolset, and both names end in `20260801`. Desktop control uses `BetaAsyncAbstractComputerToolset20260801`, and webpage control uses `BetaAsyncAbstractBrowserToolset20260801`.